**Q: What actually triggers stream handling in a Zoom RTMS backend?**

A webhook does. The Zoom plugin's `zoom-rtms` skill describes the kickoff model for Realtime Media Streams (RTMS) this way: the backend waits for an RTMS start webhook event and only then starts stream processing. With the `@zoom/rtms` JavaScript SDK, a handler filters for the start events before joining:

```javascript
import rtms from "@zoom/rtms";

const RTMS_EVENTS = ["meeting.rtms_started", "webinar.rtms_started", "session.rtms_started"];

rtms.onWebhookEvent(({ event, payload }) => {
  if (!RTMS_EVENTS.includes(event)) return;

  const client = new rtms.Client();
  client.join(payload);
});
```

The three events correspond to meetings, webinars and Video SDK sessions.